Three attempts went into connecting a theater company's private prop-inventory server to claude.ai. The developer now finds a signing authority on record that no deployment uses, and isn't sure that the last install finished cleanly.

This is a Claude Enterprise MCP tunnel, the feature that offers a private Model Context Protocol (MCP) server as a custom connector in claude.ai. Its `setup` component creates the proxy's server certificate along with the certificate authority (CA) that signs it, then adds the CA to the tunnel with a setup token so that Anthropic can verify the certificate.

Setup repairs come in two forms, and each matches one of the developer's worries. Running setup again is the repair for the doubtful install. Revoking an unused CA deals with the leftover. Unless the company uses its own certificates, `setup` works through the tunnel certificate API, which is in beta.